Updating Claude's instructions at turn ten of a chat on Amazon Bedrock (`bedrock-runtime`) depends on both the API and the model. Converse takes system instructions in its top-level `system` parameter, so the request has to go through InvokeModel instead. The model must also be one of the select models with support, and Claude Sonnet 5 is not among them; for such a model, either migrate or fall back on the top-level `system` field. The feature in question is called mid-conversation system messages.